A language-tutoring app is ready to launch its first grading run, but nobody on the team has said where the agent's commands should execute or what that machine may reach. In Claude Managed Agents, an environment answers that question. An environment is a reusable configuration template for containers, and creating a session requires an `environment_id` that points to one. The team therefore creates the environment first and supplies its ID whenever it creates a session. In TypeScript, where the call sits in the SDK's beta namespace and the SDK adds `managed-agents-2026-04-01` automatically:

```ts
const env = await client.beta.environments.create({
  name: "my_env",
  config: {
    type: "cloud",
    networking: { type: "limited", allow_package_managers: true, allow_mcp_servers: true },
  },
});
```

Because the template is reusable, later grading sessions can reference the same environment, and the app has no need to create a new one for each student.